For trademark dilution, the `infringement-triage` skill in the ip-legal plugin of Anthropic's claude-for-legal repository has Claude apply the federal TDRA (15 U.S.C. § 1125(c)) and any applicable state statute. Its fame threshold requires the senior mark to be famous to the general consuming public, and niche fame is not enough. The skill cites *Starbucks Corp. v. Wolfe's Borough Coffee, Inc.*, 588 F.3d 97 (2d Cir. 2009) as representative. When the senior mark is not plainly famous nationally, Claude flags dilution as a stretch.